**Cowork tasks follow their own retention period in Claude Desktop**

A chat retention period does not delete new Claude Desktop conversations that are Cowork tasks. Those are governed by `coworkSessionRetentionDays`, so it should be set alongside `chatSessionRetentionDays`; a mismatch between the two produces a configuration warning for administrators. The advice came with a breaking change in v4.16336.0, released 2026-11-03. Under it, having `chatSessionRetentionDays` set no longer makes an exception: for launches after 12:00 PM PT on November 10, 2026, the value `standard` is what the app reads for an unset `desktopHome` key.